`replied_in_chat` is a marker on AskUserQuestion answers, and two releases of the Claude Agent SDK for TypeScript changed its handling. Version 0.3.348 introduced a wait of up to 10 seconds for the user's message before Claude responds. Version 0.3.349 changed the handling again: Claude is told to wait for the user's message, and auto mode ignores the picks made on the card until that message arrives.